**Q: How expensive do `xhigh` and `max` get on Claude Fable 5.2? Budgeting for an overnight coding agent here.**

Both of these effort levels consume a lot of tokens. On Anthropic's internal coding evaluations, `xhigh` raised Claude Fable 5.2's scores slightly while using many more tokens. `max` goes further, with slow turns that use many more tokens than `xhigh`.

For an overnight agent, start at `high`, which is the default on the Claude API and already suits long unattended runs. Reserve `xhigh` for your hardest long-running coding and agentic work, and use it only where you have measured a gain on your own evals. Gains above `high` are uneven and task-dependent, so the additional tokens may not improve your particular job.